**The `action` key is missing from Claude's computer use input**

Finding `{ "coordinate": [500, 300] }` in a click's input, with no `action` beside it, is expected after an upgrade from `computer_20251124`. The older shape was this:

```json
"input": { "action": "left_click", "coordinate": [500, 300] }
```

Now `left_click` sits in the block's `name`, next to `"toolset_name": "computer"`, and the loop should select its handler from that pair. All other input fields stay as they were. The reply changes too: the `tool_result` is limited to `text` and `image` content and has to echo `"toolset_name": "computer"`. These rules belong to the Claude API's `computer_toolset_20260801` toolset.